An energy utility's nightly job compares the refusals logged by its Claude review service with Anthropic's records. One night both sides showed a two-hour hole, with a single unfamiliar entry on Anthropic's side.

That entry is `inference_hooks_circuit_breaker_tripped`, from Inference hooks, which only Claude Enterprise organizations have. Sustained webhook failures by the organization's AI security server trip a circuit breaker that stops enforcement, and every trip adds exactly one such activity to the Activity Feed. For as long as the breaker stays tripped, no per-request Inference hooks activities are written, so that lone activity is all the feed holds about the window. The job should look for this activity and label the hole as a tripped period. Reading it as idle time would be wrong, because the organization's failure handling setting was applied to every request made meanwhile.